**`ant auth login --scope org:admin`**

Running the following command yields an OAuth access token with the `org:admin` scope:

```bash
ant auth login --scope org:admin
```

Such a token is what the Claude API's Remove Federation Rule Workspace endpoint requires in order to disable a federation rule for a workspace. A workload identity federation rule is the other source of an `org:admin` token for this endpoint. An Admin API key cannot stand in for the token.